# Briefing: what goes into and comes out of Apollo's enrich-lead skill

**Subject.** The enrich-lead skill in the Apollo plugin for Claude Code and Cowork, a set of instructions that Claude follows to build a contact profile from an identifier.

**Sequence.** The work runs in five steps: (1) parse the input, (2) enrich the person, (3) enrich their company, (4) present the contact card, and (5) offer next actions.

**What is collected.** Step 1 asks Claude to pull out every identifier the user has given. There are five kinds: first and last name, company name or domain, LinkedIn URL, email address, and job title. The title is the only one labeled as a matching hint.

**What is sent.** In step 2, all available identifiers go to the `apollo_people_match` tool, after the user is told that enrichment consumes 1 Apollo credit. A known name fills `first_name` and `last_name`. A known company fills `domain` or `organization_name`. The parameters `linkedin_url` and `email` are used when the user provided those values. The skill also says to set `reveal_personal_emails` to `true`.

**What is returned.** Step 4 prescribes an exact layout. The card's first line has the full name in bold and the title. The second line gives the company name, industry and employee count. A table with two columns, Field and Detail, follows in this order:

- Contact rows: work email, personal email (if revealed), and direct, mobile and corporate phone.
- Profile rows: location as city, state and country, and the LinkedIn URL.
- Company rows: domain, revenue as a range, total funding raised, and HQ location.